**Isolating a plugin scan from untrusted submissions**

A repository that takes fully untrusted plugin submissions gets stronger isolation by moving the policy scan into its own job with `permissions: {}`. The reason is that the scan executes as a step of whichever job calls it and therefore has that job's `GITHUB_TOKEN`. This recommendation comes from the isolation note in the README of `scan-plugins`, a GitHub Action in anthropics/claude-plugins-community.